Overriding the API version from an interceptor means swapping out a value that is already there, once you run the Claude API Java SDK version for API version `2026-10-21`. The default `anthropic-version` header now arrives ahead of interceptors, so the v2 habit of calling `putHeader` leaves the default in place alongside your value. The builder call that sets your version without that duplicate is `replaceHeaders`:

```java
request.toBuilder()
    .replaceHeaders("anthropic-version", version)
    .build();
```